**Separating owned artifacts from shared ones in a listing**

To tell the artifacts a user owns from the ones other people shared with them, a TypeScript Agent SDK application checks a marker on each listed row. That marker is `rel`, with the value `"mine"` for ownership and `"shared"` for an artifact shared with the user. It exists only when the listing's scope is something other than `"mine"`. In those same cases the result states the scope that was used, `"shared"` or `"all"`, in its `scope` field. On a default listing both are absent, so code reading the `Artifact` tool's `ArtifactOutput` has to treat them as optional.